**Q: We provide Claude Desktop on Windows VDI, but I'd rather have the coding sessions run on our remote dev machines than on the virtual desktops. Is there a supported way to do that?**

Yes. To run Code tab sessions on remote machines, an administrator turns off local sessions and distributes SSH connections. The Code tab is where Claude Code runs inside Claude Desktop, and each conversation there is a session.

SSH sessions don't need nested virtualization on a Windows virtual desktop. On non-persistent desktops, you still need to persist `Claude-Data`, `Claude-3p`, and `Packages\Claude_pzs8sxrjxfjjc` under `%LOCALAPPDATA%`. Otherwise, users lose their list of SSH sessions at each Windows sign-in, and Claude Desktop can't rejoin a task still running on a remote machine.